The developer of a competitor price tracker put a $5 limit on the deployment that launches its agent runs. After ten runs, total spend is well above $5. He then lowers the limit and notices that a run already underway ignores the new figure.

Both observations match how budgets work on Claude Managed Agents (beta) deployments. The deployment's `budget` is copied onto each session the deployment starts. A `max_list_cost` amount of `"500"` (cents, so $5) therefore bounds every run separately and says nothing about the deployment's cumulative spend. Ten runs each get their own $5 ceiling.

Because the cap is a copy, editing the deployment's budget reaches only sessions started afterward. To alter the run in progress, he updates that session's own budget, choosing a value strictly greater than the list cost it has already consumed.